`anthropic-version` and `anthropic-workspace-id` are the two headers listed for the Claude API's Get Skill Version endpoint, `GET /v1/skills/{skill_id}/versions/{version}`. Both take string values and both are optional. The example curl requests set `anthropic-version: 2026-10-21` on every platform, and the Claude Platform on AWS example also sends `anthropic-workspace-id` with the value of `$ANTHROPIC_AWS_WORKSPACE_ID`.